Before a release, the maintainer of a legal-drafting helper wants to look over everything her repository manages on the Claude API. She needs the resources that aren't changing as well, and she wants complete field values to compare against her files. Until now she has opened each agent in the Claude Console one by one.

`ant apply`, the `ant` CLI command (version 1.30.0 or later) that syncs agents, skills and other resources from files, prints a plan before acting. The `--verbose` flag, short form `-v`, makes that plan show unchanged resources and full field values:

```bash
ant apply --verbose
```

Since she only wants to inspect, she can add `--dry-run`, which prints the plan and exits without applying or writing the lockfile `claude-lock.json`:

```bash
ant apply --dry-run -v .
```